**`block_binding` plus thinking off on the Claude Messages API: allowed?**

Not allowed. `block_binding` is a field of the preserved thinking feature, and a request that sends it while thinking is turned off returns a 400 error. Drop the field from any request where `thinking.type` is a thinking-off value, such as `"disabled"` on Claude Opus 5 or Claude Haiku 5.5, or `"between_tools"` on Claude Sonnet 5.5. With either value, `thinking` takes no field other than `type`. Thinking block clearing has the same conflict. If speed or cost is your motive, lowering effort is the better first step than turning thinking off.